**`user.custom_tool_result` timing and order with async tools**

`user.custom_tool_result` returns the output of a custom tool to a Claude Managed Agents session. When the session was created with async tools, so that the agent works on during calls, the client may send answers while the status is `running` and in whatever order suits it. The event names its call through `custom_tool_use_id`. In the Python SDK, with `call` as the call's event and `text` as the tool's output:

```python
client.beta.sessions.events.send(session.id, events=[{
    "type": "user.custom_tool_result",
    "custom_tool_use_id": call.id,
    "content": [{"type": "text", "text": text}],
    "is_error": False,
}])
```